In the Python SDK, `client.beta.organization.claude_tag.bundles.credentials.retrieve` reads a single credential from a Claude Tag Bundle. The credential's `apc_` ID is the positional argument, and the Bundle's `capp_` ID goes in the `bundle_id` keyword. This method is part of the Claude Tag API, which is in beta and limited to Claude Enterprise organizations.

```python
client = anthropic.Anthropic()

credential = client.beta.organization.claude_tag.bundles.credentials.retrieve(
    "apc_01SvpyRQK3nN6eH9uhRA7n1q",
    bundle_id="capp_011CZkZjLP1cWxj5EtMmdgbq",
)

print(credential.display_name)
```